**The five common prefill scenarios**

Prefill, a partial assistant message for Claude to continue, commonly served five purposes. Each has a migration path for Claude 4.6 and later models and Claude Mythos Preview, which return a 400 error for prefill on the last assistant turn:

- Controlling output format: instructions, structured outputs, or enum tools for classification.
- Eliminating preambles: a direct system prompt instruction, among other options.
- Avoiding bad refusals: clear prompting in the `user` message.
- Continuations: a user message quoting the interrupted text, or a retry when it carries no UX penalty.
- Context hydration and role consistency: the user turn, tools, or context compaction.